Beatriz, an independent developer, wrote a plugin that works alongside a well-known calendar service. To help people find it, she put that company's brand in the plugin's name and display name, and in the author field too.

The Claude plugin directory holds a plugin for a reviewer when its name, `displayName`, or `author.name` in `plugin.json` could be mistaken for an existing plugin, publisher, connector, or well-known brand that isn't the submitter's. The report uses one of these titles:

- **Name matches a known brand**
- **Name may be confused with an existing listing**
- **Publisher name may be confused with another**, for `author.name`

A hold isn't a rejection: Beatriz can submit, an Anthropic reviewer reads the version before it goes live, and the hold can recur on each new version. She switches all three fields to her own names.